`apiKeyHelper`, the command Claude Code runs to get its credential, has a rerun rule for cloud providers behind an LLM gateway in v2.1.318 or later. The command reruns when a gateway request fails with `401`, but not `403`, and you set `CLAUDE_CODE_SKIP_VERTEX_AUTH` for Google Cloud's Agent Platform, `CLAUDE_CODE_SKIP_ANTHROPIC_AWS_AUTH` for Claude Platform on AWS, or `CLAUDE_CODE_SKIP_MANTLE_AUTH` for Amazon Bedrock Mantle. The rule holds only when the helper's output is the credential Claude Code sends and `ANTHROPIC_AUTH_TOKEN` isn't set.